A technical writer's session started without the style-guide repository it was meant to read from, because the machine's git account had no access. Nadia, the administrator, has now granted read access and wonders whether the skip is permanent for that session.

It isn't. In Claude Code self-hosted environments (public beta on Team and Enterprise plans), a runner executes cloud sessions inside the company network. With no `checkout` hook, it skips a read-only repository when the git host refuses its access check, logging `[runner:warn] could not access context source`. The access check runs again each time the session starts on a runner. Once the runner's git identity has read access, the next start clones the repository that was skipped.

Older runners behaved differently: before v2.1.274, each of these access refusals failed the session start instead of skipping the repository.